Resumable Messages on Amazon Bedrock are in beta on the Messages API, outside AWS GovCloud. The feature lets a paused Claude response continue in a later request with a resumption token. Ten models are listed for this platform:

- Claude Fable 5.1 and Claude Fable 5
- Claude Mythos 5.1 and Claude Mythos 5
- Claude Opus 5.5, Claude Opus 5, and Claude Opus 4.8
- Claude Sonnet 5.5 and Claude Sonnet 5
- Claude Haiku 5.5

Amazon Bedrock (bedrock-runtime) is a separate offering with its own model list.